`anthropic_beta_external_storage` and `anthropic_beta_workspace` are two resource types that arrived in version 0.2.0 of the Anthropic Terraform provider, released on 2026-12-15. The first represents a storage bucket in the user's own cloud account, which Anthropic writes inference data to. The second attaches that storage to a workspace through `inference_data_privacy`. Both types come with two data sources: one that reads a single object and one that reads a list.